**Q: Our numbers live in Salesforce. Can Claude build a dashboard from them, or would I have to write the queries myself?**

Use the Data template, one of the starting points for Claude artifacts. It builds from your data platforms or connected apps, Salesforce being one example, and Claude writes the queries for you. Every chart displays the query behind it and the time it was last refreshed, so you can see where a number came from. Besides dashboards, the Data template produces data stories, narrated short videos, and letters.

It is offered on Pro, Max, Ultra, Team, and Enterprise plans, and not on Free. On Enterprise, it turns on by default on November 20, 2026, unless an owner has already saved a setting.